Mend AppSec MCP, which brings Mend.io application security (AppSec) intelligence into Claude, names its tools in its Claude marketplace listing. Among them are `mend-code-security-assistant`, `mend-dependencies-assistant`, `mend-findings`, `mend-get-finding-details`, `mend-get-mcp-rules`, `mend-get-projects-tree`, `search_docs`, `mend-cli` and `mend-suppress`. Eight of these nine names begin with `mend-`, and `search_docs` is the exception.